**`ANTHROPIC_AUTH_TOKEN` and `ANTHROPIC_API_KEY` in a manual gateway setup**

`ANTHROPIC_AUTH_TOKEN` and `ANTHROPIC_API_KEY` are the two variables that can hold a developer's personal credential when Claude Code connects to an LLM gateway. `ANTHROPIC_AUTH_TOKEN` is for a bearer-token gateway, and `ANTHROPIC_API_KEY` is for an `x-api-key` gateway. An administrator who has no managed-settings distribution in place tells each developer which one applies. The same handoff includes the gateway URL, that developer's credential, and any conditional variables along with their values, so that developers can set everything themselves.